# Glossary: the parts of a self-hosted sandbox in Claude Managed Agents

These terms apply to Claude Managed Agents, which is in beta (header `managed-agents-2026-04-01`). Three of them, the environment, the environment key and the worker, are the new pieces in a self-hosted setup, and the self-hosted sandboxes quickstart walks through all three.

**`self_hosted` environment.** The environment you create when tools and code should run on your own infrastructure. After creating it, you put its ID in new sessions and deployments. The agent stays the one you already have.

**Worker.** The program you run to carry out the agent's bash and file tool calls and return each result. Claude Models on Google Cloud (Anthropic managed), a platform where Anthropic operates the service, adds a step: you write the worker yourself instead of running a prebuilt worker.

**Environment key.** The credential a worker authenticates with, generated in the Claude Console. Workers on Claude Platform on AWS and on Claude Models on Google Cloud (Anthropic managed) don't use one. They authenticate with the platform's credentials.

**Application credentials.** What your own application uses to call the service: an API key, AWS credentials or Google Cloud credentials. These are separate from the environment key, and a switch from a cloud environment to a self-hosted sandbox leaves them as they were.

**Operator.** Whoever runs the worker hosts, which in a self-hosted sandbox is you. Hardening the sandbox image is operator work. So is storing the environment key and rotating it, wherever the worker uses one.